**Q: I'm building my first Claude Code plugin marketplace. My `marketplace.json` is inside `.claude-plugin/` and my plugin is in `plugins/formatter`. Which folder does the path in the plugin entry start from?**

It starts from the marketplace root, which is the directory that contains `.claude-plugin/`. Claude Code doesn't resolve relative plugin paths from `.claude-plugin/` itself, even though `marketplace.json` is saved there. For your layout, the entry is:

```json
{ "name": "formatter", "source": "./plugins/formatter" }
```

Claude Code reads that as `<root>/plugins/formatter`, while the marketplace file stays at `<root>/.claude-plugin/marketplace.json`. You don't have to climb up a level, and a path containing `..` would fail validation. Relative paths resolve only when Claude Code has the marketplace's files, which holds for marketplaces fetched through `github`, `git`, `file`, or `directory` marketplace sources.